Every file of a game studio's engine has been translated, none of it has been compiled, and the technical director expects a flood of errors. She needs a way to split them among many agents without each one starting its own build.

Step 4 (Compile) of the Claude Code Migration Kit, run by `prompts/05-survey-build.md`, is built for this. One scripted survey build runs the compiler across everything and emits the error list as a machine queue, sliced by module and ordered leaves-to-root. Parallel fixers, the agents that repair errors, work through that queue without compiler access. The daemon that owns the build is the only process that runs it. The cycle of building and fixing repeats until the build is clean.